**Questions and answers: watching subagents in Claude Managed Agents**

Claude Managed Agents is in beta. Raw requests send `anthropic-beta: managed-agents-2026-04-01`, and the SDKs add that header automatically on `client.beta.sessions.*` calls.

*What is a session thread?*
It is the event stream of one subagent inside a multiagent session. Threads let a client follow one subagent's activity separately from the others.

*How does a client find out which threads a session has?*
It calls ListThreads, `GET /v1/sessions/{session_id}/threads`. Results are paginated, so one response may not hold every thread. The Python and TypeScript method is `client.beta.sessions.threads.list`.

*Where do a thread's status and usage come from?*
GetThread, `GET /v1/sessions/{session_id}/threads/{thread_id}`, returns the thread object. It carries `status`, `usage`, `stats`, `parent_thread_id` and a snapshot of the `agent`. In Python and TypeScript the call is `client.beta.sessions.threads.retrieve`.

*Can a client read what a subagent has already done?*
Yes. ListThreadEvents pages through the past events of one thread at `GET /v1/sessions/{session_id}/threads/{thread_id}/events`.

*And follow it as a stream?*
StreamThreadEvents delivers one thread over server-sent events (SSE) at `GET /v1/sessions/{session_id}/threads/{thread_id}/stream`.

*Is the thread stream URL the session stream URL with a thread ID inserted?*
No. The endings differ:

```
GET /v1/sessions/{session_id}/events/stream
GET /v1/sessions/{session_id}/threads/{thread_id}/stream
```

The first line streams at session level and has `events` before `stream`. The second streams one thread and has no `events` segment. The SDK name does include that word, `client.beta.sessions.threads.events.stream`, so the method name cannot be copied into a URL segment by segment.